Why would every case cited in a draft come back marked as unchecked? A litigator at a small defense firm, about to open her first matter in Claude's litigation-legal plugin, asks exactly that. The plugin's cold-start-interview skill, in Anthropic's claude-for-legal repository, tells users to connect a research tool before their first matter. Without one, Claude is to flag every citation as unverified. With one, it is to verify citations against a current database. The steps depend on where she works with Claude. In Cowork, she connects the tool under Settings → Connectors. In Claude Code, she authorizes it when a skill prompts her to. Until she does one of these, the unverified flags are the intended behavior.